Devon designs landing pages and has a browser agent step through a new sign-up flow. After each step he wants an image of what the browser window is showing at that moment.

The `screenshot` tool in the Claude Messages API's browser toolset provides it. Its input type is `BrowserScreenshotInput`, and its job is to capture the current browser viewport. The one input, `tab_id`, is optional and picks the tab; without it, the active tab is captured.

A call appears as a `BrowserScreenshotToolUseBlock` with `name: "screenshot"` and `toolset_name: "browser"`. For Devon's single-tab flow, the input can be empty:

```json
{}
```

Coordinate targets in the browser toolset are given in viewport pixels, the same frame as a full-viewport screenshot, so positions in such a capture and positions in a coordinate target share one frame.